Advisors have usually forgotten which tools they hooked up during onboarding, according to Anthropic's Claude for Financial Advisors plugin. For that reason a remark like "nothing is connected" is not treated as proof. Claude is to search for the tools of every data source first, and only afterwards call any of them unconnected, presenting the gap as its own finding rather than repeating the advisor's claim. The instruction comes from `/pre-meeting`, the plugin's skill for building a client review prep document.